`telemetry-destinations-2026-08-11` was the beta header that the telemetry destinations API on Claude Platform required while OpenTelemetry export was in beta. The requirement ended on December 16, 2026, when OpenTelemetry export came out of beta. After that change, a request to the telemetry destinations API did not need to carry `telemetry-destinations-2026-08-11`.